# Questions About Using Your Phone with Claude Desktop's Code Tab

**Can I still send tasks to Claude Desktop through Dispatch?**
No. Dispatch is retired. Claude Code on mobile is the way to send work from a phone.

**What makes a Desktop session visible on my phone?**
Remote Control does. When it connects a local or SSH session, that session is listed in the Claude apps on devices signed in to your claude.ai account and at claude.ai/code.

**Which choice in the "Use Remote Control from your phone and other devices" dropdown lets me pick up Desktop sessions without offering folders?**
**Only continue existing sessions**. New Desktop sessions connect, and Desktop offers no folders to other devices.

**What if I want to begin sessions from my phone but keep new Desktop sessions unconnected?**
Choose **Only start new sessions**. Desktop offers your folders to other devices for new sessions, and new Desktop sessions don't connect.

**What do the other two choices do?**
**Continue and start new sessions** does both: new Desktop sessions connect, and folders are offered. **Off** does neither.

**How do I stop Desktop from offering my folders?**
Select either **Off** or **Only continue existing sessions**. The two differ in whether new Desktop sessions connect.

**My phone already lists a session I'm finished with. How do I hide it?**
Archive it in Claude Desktop. The session's Remote Control copy is archived along with it, so it drops out of the default session list on your phone and other devices.